`.putAdditionalHeader("Secret-Header", "42")` passes its value as a plain string, and `.putAdditionalQueryParam("secret_query_param", "42")` does the same. The third method for undocumented parameters in the Anthropic Java SDK differs in the documented pattern: `putAdditionalBodyProperty()` is given its value wrapped in a `JsonValue`, the SDK's class for JSON values. Use all three with trusted input data only when calling the Claude API.

```java
import com.anthropic.core.JsonValue;

MessageCreateParams params = MessageCreateParams.builder()
    .maxTokens(1024L)
    .addUserMessage("Hello, Claude")
    .model(Model.CLAUDE_OPUS_5_6)
    .putAdditionalHeader("Secret-Header", "42")
    .putAdditionalQueryParam("secret_query_param", "42")
    .putAdditionalBodyProperty("secretProperty", JsonValue.from("42"))
    .build();
```